**What the identifier `browser_toolset_20260801` refers to**

`browser_toolset_20260801` names the browser use tool on Claude Platform, whose purpose is tasks inside webpages. Claude Sonnet 5 supports it. That support is additional to the model's support for computer use, which is reached through different identifiers: the `computer_toolset_20260801` toolset or the `computer_20251124` tool version. A developer on Claude Sonnet 5 therefore has both browser use and computer use available.